**I added a longer `ConnectTimeout` at the bottom of my SSH config, assuming the last value wins. Claude Desktop still times out. Why?**

`ssh` uses the first value that it finds for a host, not the last. If a `Host *` entry higher in the file sets `ConnectTimeout`, that value applies, so keep your machine's entry above it.

For Claude Desktop SSH connections, set `ConnectTimeout` in the remote machine's `Host` entry in `~/.ssh/config` on your computer. If you entered `user@hostname` in the connection's **SSH host** field, name the entry `Host hostname`. After saving the file, quit and reopen Desktop, which is the last step of the change.